Checking a parcel's status takes a courier company's agent about four exchanges: a question, two lookups and a reply. It runs on Claude Haiku 5.5 in Claude Managed Agents, and the developer expected reused context to cut costs far more than it does. Managed Agents already applies prompt caching, and short sessions limit how much it returns.

In Anthropic's October 7, 2026 run of 79 scripted Managed Agents tasks on Claude Haiku 5.5, the caching factor (token cost with all input at the uncached price, divided by the cost with caching) was only 1.7. A second run on October 8 gave 1.7 as well. Sessions there had a median of 4 requests. Most input tokens arrived as tool results on the second or third request, so they were read from the cache only once or twice. A modest saving is the pattern to expect from sessions this brief.